# The life of the messages in front of a compaction block

Threshold compaction, in beta on the Claude Messages API (`compact-2026-01-12`), condenses older context into a `compaction` block. Async tools add a period during which the summarized messages still have work to do. That period has three stages.

**Stage one: a call is open.** An async tool call may receive several `tool_result` blocks over time. Its state at a compaction is decided by the most recent result ahead of the `compaction` block: if that result carries `status: "running"`, the call is running.

**Stage two: the history stays.** Return the block to the API as you normally would, and leave every original message in place before it. The API needs those messages to match later `tool_result` blocks to the call. Remove them and the request fails with the `unexpected tool_use_id` error. With them, the call takes its later results normally, whether the block holds a summary or not. The call's completion doesn't end this stage, so keep the messages after the final result arrives.

Retaining the history is cheaper than its size suggests. Claude still gets the call and its newest result, and when the block contains a summary, those two items are the only parts of the retained messages counted as input tokens. That reduction depends on the summary being present.

**Stage three: release.** The messages can go once a later `compaction` block meets two conditions: it has a summary, and no call was running when it was created. Everything before that later block can then be dropped. One side effect needs attention: any `tool_addition` or `tool_removal` block among the dropped messages is undone.